Project-specific guidelines and project-specific test conventions are meant to reach agents through skills in the standard Claude Code plugin example from plugin-dev's plugin-structure skill (anthropics/claude-plugins-official). For guidelines, the skill is `code-standards`, which the `code-reviewer` agent's file states it loads automatically. For test conventions, the skill is `testing-patterns`, and the `test-generator` agent's file makes the same statement about it. The sample plugin containing both pairs is `code-quality`.